**Q: My bot greets people first, so its "Hi, how can I help?" is message zero in what I send to Claude. It gets a 400. And a misspelled model would be a 400 too, right?**

The greeting is the cause of your 400. In a Claude API request the first message must have role `user`, and starting with `assistant` is rejected.

A misspelled model ID fails differently: it returns a 404 `not_found_error`, which you fix with a valid ID such as `claude-opus-5-6`. This request gets both right:

```json
{
  "model": "claude-opus-5-6",
  "max_tokens": 1024,
  "messages": [{"role": "user", "content": "Where is my order?"}]
}
```

Neither error is retryable, so the request itself has to change.